`inference_hooks_circuit_breaker_tripped` is the Activity Feed activity written when the circuit breaker of Inference hooks (Claude Enterprise) trips and stops contacting the organization's AI security server. Each trip produces exactly one activity, however many requests it affects. A SIEM or other monitoring that ingests the feed can raise alerts from it. The activity is recorded only if the organization has the Compliance API enabled. Administrators also get a notice of the trip in the claude.ai notification center.